Every three months, a junior associate stitches together a document for one fund's review meeting. It opens with how the fund is doing overall and then gives each company its own page, and building it means pulling numbers from Chronograph company by company.

The Chronograph GP plugin for Claude covers this with `chronograph-fund-quarterly-review-pack`. It generates a consolidated quarterly review pack from Chronograph data, with two parts: a fund-level summary, and a one-pager section for every portfolio company in the fund. That matches the shape of the associate's document. The pack is built for a single fund, so it describes one fund and all of that fund's companies. The plugin, aimed at general partner (GP) teams in private capital, is added from its Claude marketplace listing with the "Add to Claude" button.